**Q: Ran the knowledge-wiki notebook and can't find any run logs in my clone of the repo. Where did they end up?**

They are outside the repository on purpose. The knowledge-wiki quickstart (`managed-agents/knowledge-wiki` in anthropics/claude-quickstarts) writes its run records under the system's temporary directory, at `/tmp/knowledge_wiki-<uid>/runs/`, which only the user can read. Setting the environment variable `COOKBOOK_RECORDS_DIR` sends them to that directory instead. The quickstart never writes run records into the repository, because the records hold the contents of the documents that were processed.